**Q: I'm new to AWS. My shell has three credential variables: an access key ID, a secret key and a session token. curl's `--user` seems to take only two. What do I do with the token when I update a Claude telemetry destination?**

Send the session token in its own header, named `x-amz-security-token`. Anthropic's curl example for the beta Update a Telemetry Destination operation on Claude Platform on AWS splits the three values like this:

```bash
--aws-sigv4 "aws:amz:$AWS_REGION:aws-external-anthropic" \
--user "$AWS_ACCESS_KEY_ID:$AWS_SECRET_ACCESS_KEY" \
-H "x-amz-security-token: $AWS_SESSION_TOKEN"
```

The access key ID and the secret access key go together in `--user`, alongside the `--aws-sigv4` option that signs the request. The value of `$AWS_SESSION_TOKEN` goes in the header. These lines belong in a POST to `https://aws-external-anthropic.$AWS_REGION.api.aws/v1/organizations/telemetry_destinations/$DESTINATION_ID`, which changes the settings of the OTLP/HTTP endpoint that receives your OpenTelemetry spans.